A teammate needs permission to call the API in a workspace, and the organization runs on Claude Platform on AWS. Picking a role such as Workspace Developer in the Claude Console is not the route, because members and workspace roles aren't assigned on that platform. Claude Models on Google Cloud (Anthropic managed) works the same way. On both, the permission comes from the cloud provider's identity and access management, known as IAM.